**My 50 MB archive uploads as a plugin without complaint, but a marketplace archive of similar size gets 413 at validation. And what's the 409 I sometimes see?**

The Claude Enterprise Plugins API has two body-size limits. An upload can be up to 200 MB, while marketplace validation stops at 32 MB. Exceeding either returns `413`. For validation, trim the archive or validate the repository by URL instead.

A `409` signals a conflict, and it arises in three situations:

- A name is already taken.
- A version's `content_scan` reads `processing`, so its scan has not finished.
- A conflicting upload is in progress.